**Is there a Claude plugin for working with Mastercard's APIs?**

Yes. Mastercard Developers is a plugin listed in the Claude marketplace at claude.com/marketplace/plugins/mastercard-developers. Its tagline is "Up-to-date Mastercard APIs, docs, and guides", and its purpose is to connect an AI assistant to Mastercard's developer platform. The listing page has an "Add to Claude" link. The listing calls the plugin a server and says that it gives AI agents live access to Mastercard's full API catalog, so the assistant can retrieve Mastercard's documentation and integration guides through the plugin's tools.